**Q: Our laptops all have `HTTPS_PROXY` set. What do we need to change for Claude Code to work with our Claude apps gateway?**

When `HTTPS_PROXY` or `HTTP_PROXY` applies to the gateway host, sign-in has an extra requirement. One of these must be true:

- The proxy's hostname resolves to private addresses.
- The gateway host is listed in `NO_PROXY` on developer machines.

Check for the lowercase variable too. If those machines also set `no_proxy`, add the gateway host there as well. Otherwise model requests still go through the proxy, even though `NO_PROXY` lists the host. For a Claude apps gateway at `https://claude-gateway.internal.example.com`, the host to add to both variables is `claude-gateway.internal.example.com`.